To record which features of a Claude Code plugin are switched on, a settings file can list them in YAML under a `features:` key:

```yaml
features:
  - ai_suggestions
  - auto_formatting
  - advanced_refactoring
experimental_mode: false
```

The same frontmatter carries `enabled: true`, and `experimental_mode: false` signals that experimental mode is off and only stable features apply. This arrangement is the Feature Flag Pattern template, `.claude/experimental-features.local.md`, which the plugin-settings skill of the plugin-dev toolkit provides as an example.